**I figured `agents.update()` merges, so I'd change only the `type` inside `multiagent` and keep everything else. And my running sessions pick up the change, right?**

Both assumptions are wrong for a type change. In Claude Managed Agents (beta), changing the type of an agent's `multiagent` block replaces the entire block. Any member you leave out of the update takes its default value.

That matters when going from `coordinator` to `multiagent_20261001`. Omit `workflows` and dynamic workflows, the background runs of many agents, come on because that's the default. Omit `subagents.inline_agents` and the agent may delegate to agents it defines itself, which is also on by default. Include every member you care about in the one update that changes the type.

As for sessions, those that already exist keep the old block. Create a new session to try the new configuration.